**Labels carried by a vault credential in the Claude API**

Besides its identifiers, the vault credential in Anthropic's sample response carries a key-value pair and a readable name. The pair `"environment": "production"` sits inside an object called `metadata`, and the name `"Example credential"` is the value of `display_name`. Both belong to the example 200 response of Retrieve a Credential, the beta Claude API call `GET /v1/vaults/{vault_id}/credentials/{credential_id}`.